A result below 80% is not a pass, while a result of exactly 80% or anything above it is. A learner who wants the completion badge therefore needs to reach at least that score. This requirement belongs to the final course quiz of AI Fluency for educators, which is taught on Claude Academy.